An IT administrator at a design studio is asked to approve a desktop add-on that gives Claude access to local project files. His question is simple: once installed, what could this thing reach?

The add-on is an MCPB bundle, a local MCP server packaged with its runtime. According to the security reference of the `build-mcpb` skill in Anthropic's `mcp-server-dev` plugin, the server process runs with the user's full privileges. It can read any file the user can read, spawn any process and hit any network endpoint, because MCPB provides no sandbox.

The reference concludes that the tool handlers, the server code that runs when Claude calls a tool, are "the only defense." His review therefore belongs in that code: how it checks paths, how it launches processes, what it can write or delete, and how much it returns.